A developer who wants to learn how to run Anthropic models through Google Cloud's Agent Platform can find structured training in Claude Academy. Six themes make up that training: getting set up, writing prompts, giving Claude tools, building retrieval augmented generation (RAG), designing agents, and applying patterns for production deployment. The course that brings them together is titled "Claude on Google Cloud".